`read_only` is a boolean that the Claude Tag API adds to a Bundle credential in a response, and it is `true` for a read-only credential. Other fields appear beside it, in addition to the ones that were sent. `type` is always `bundle_credential`, `id` is the credential's ID and starts with `apc_`, and `bundle_id` is the ID of the Bundle. `created_at` and `updated_at` are RFC 3339 timestamps for when the credential was added and last changed. The API is in beta, and only Claude Enterprise organizations have it.